**Decision guide: Specific Google data, Limited, or Trusted for the Claude Console**

Google classes the Claude Console for Claude Models on Google Cloud (Anthropic managed) as a third-party app. An administrator may need to allow it when the **Unconfigured third-party apps** setting (Google Admin console, **Security > Access and data control > API controls > Settings**) is set to something other than **Allow users to access any third-party apps**, or when the organization restricts Google services. Allowing it involves choosing a level of **Access to Google data**.

| Option | What the app can reach | When to choose it |
| --- | --- | --- |
| **Specific Google data** | Only the scopes the administrator specifies | When you can specify all three required scopes |
| **Limited** | Unrestricted Google services only | When the organization restricts no Google services |
| **Trusted** | All Google services, restricted and unrestricted | Only when neither other option can be used |

With **Specific Google data**, the list must be complete: `openid`, `email` (equivalently `https://www.googleapis.com/auth/userinfo.email`), and `https://www.googleapis.com/auth/claude.api`. A scope left off the list is one the app cannot request.

**Trusted** comes last for a concrete reason. The Claude Console asks for just those three scopes, but the **Trusted** setting does not hold it to them.

This choice governs what the app may access. It does not replace the user's own consent step where Google shows one. A person who sees the checkbox **See, create, edit, and delete your Anthropic-managed Claude Platform resources** has to select it, using the Google account they use in the Google Cloud console, and click **Continue**. Otherwise the Claude Console cannot connect and prompts another try.